`CLAUDE_CODE_AUTO_BACKGROUND_WORKER_CHECKIN_SECONDS` is a former Claude Code environment variable. It was removed in Claude Code v2.1.283, and `CLAUDE_CODE_WORKER_CHECKIN_SCHEDULE` is the variable to use instead. A shell profile such as `~/.bashrc` or `~/.zshrc`, or the `env` key of a `settings.json` file, that still sets the old name refers to a variable that v2.1.283 removed.